A Console Admin API key's secret starts with `sk-ant-admin01-`. The Claude Console shows it in full exactly once, right after the key is created on the Admin keys page, and doesn't display the complete value again. Copy the secret while it is on screen and store it in a secrets manager, since a program that holds it can manage the organization the key was created in.